The Fulfil connector for Claude includes an analysis capability: Claude can run SQL against the data warehouse of Fulfil, an ERP for growing e-commerce brands. These queries are read-only. Fulfil's Claude marketplace listing positions them for questions that the standard reports don't answer, and its example is gross margin by channel over the last four quarters.